Two parts of the Claude Code Migration Kit remained unexercised after its first two test runs: the Step 4 survey build and deny rules triggering in earnest. The fixes from Run 2 also needed a live test. To cover all of this, the translated target files in the Run 2 repository were deleted so that the queue reopened, while the amended rulebook, the inventory and the dependency map from Steps 1–2 were kept. Anthropic's RUN-NOTES.md for the kit records this exercise, dated 2026-06-11, as Run 3, C → Rust on a forced expensive-referee path.